**How the Anthropic Terraform provider structures the Compliance API status**

Whether an organization's Compliance API is enabled is represented in the public beta Anthropic Terraform provider by a pair of nested attributes. They sit inside `state`, the top-level attribute of the `anthropic_compliance_settings` data source. Neither can be set, since both are read-only, and although both are of type Attributes, their documented nested schemas contain no fields. The pair is named `enabled` and `disabled`, which gives these full paths:

```
state.enabled
state.disabled
```